**Reaching Intapp Celeste products from Claude**

Someone who wants Claude to work with Intapp Celeste products can find an integration for that job on the Claude Marketplace. According to its marketplace page, the access it provides is both secure and compliant, a description that comes from the listing itself. The integration is a connector, meaning a link between Claude and that set of products, and it is published under the name Intapp Celeste.